**Our export of Claude Code analytics fires at 00:05 UTC for the day that just ended. Any risk in that timing?**

There is some. The Claude Code Analytics API isn't instant: its metrics become available with a delay of up to 1 hour, which exists to keep results consistent. Five minutes after midnight UTC, Claude Code activity from the last stretch of the previous day may not have shown up yet.

Because `starting_at` names a UTC date, the simple fix is to schedule the export more than an hour after that UTC day ends. The same delay applies whenever you query the current date, where the most recent work can still be missing from the results.